**Lab exercise: an hour with Claude for Foundation Models on a Mac**

*Goal.* See Claude stream a reply in a terminal, then bring the package into a project of your own. Claude for Foundation Models is a beta Swift package that plugs Claude into Apple's Foundation Models framework as a server-side language model.

*Equipment.* You need Xcode 27 (beta) and, for Part A, a Mac running macOS 27. Apps built on the package can target iOS 27, macOS 27, visionOS 27 or watchOS 27, which are all betas and are the OS versions whose framework supports server-side models.

*Part A: run the sample.* Open the repository at `https://github.com/anthropics/ClaudeForFoundationModels` and find `Examples/ClaudeExample`. It is a complete command-line target that streams one chat turn to the terminal, and it runs only on a macOS 27 host. Run it once as it is. Run it again with the `--search` flag, which switches on server-side web search for that turn.

*Part B: install the package.* In Xcode, use **File** > **Add Package Dependencies…** with the repository URL, or put this entry in the `dependencies` array of `Package.swift`:

```swift
.package(url: "https://github.com/anthropics/ClaudeForFoundationModels.git", from: "0.1.0")
```

Add `ClaudeForFoundationModels` to your target's dependencies, and start a source file with both imports:

```swift
import FoundationModels
import ClaudeForFoundationModels
```

*Part C: inspect the model constants.* Look up `ClaudeModel`, the type that identifies models, in Xcode to see the current list of constants. Their names follow the API model IDs, so `.opus5` stands for `claude-opus-5`, and each constant includes its model's capabilities. Expect the list to grow with package releases, because that is how constants for new models are delivered.